Claude Sonnet 5.6 is the model to consider starting with on Claude Platform when an application needs speed and capability for well-scoped coding, agent, and enterprise workloads. Example use cases for Claude Sonnet 5.6 are bug fixes, targeted code generation, data analysis, content creation, visual understanding, and agentic tool use.